**Q: How can a Claude Code hook keep a teammate from going idle, or keep a task open until it's really finished? I tried `continue: false`.**

That field isn't the right signal. For the `TeammateIdle` and `TaskCompleted` hook events, either exit with code 2 or return a top-level `decision: "block"`. Both keep the teammate working or the task open:

```json
{
  "decision": "block",
  "reason": "Test suite must pass before proceeding"
}
```

Returning `continue: false` has the opposite result, since the teammate goes idle. There is one exception: Claude Code ignores `continue: false` on a `TaskUpdate` call. Pick one signaling approach per hook, either exit codes alone or exit 0 with JSON.